An architect at a logistics firm, Oyelaran, sketches an agent that hands parts of a migration to helper agents. His diagram has each helper stopping to ask the operator which database table to treat as authoritative.

That design runs into a limitation of the Claude Agent SDK. `AskUserQuestion`, the tool Claude uses to put multiple-choice clarifying questions to a user, is not currently available in subagents spawned via the Agent tool. The helpers in his diagram are such subagents, so they cannot use it to reach the operator.

Oyelaran's `canUseTool` callback, which receives Claude's approval requests and questions, should therefore not count on `"AskUserQuestion"` calls coming from those subagents. For a decision he already knows is needed, such as the table choice, he can ask the operator from his own application logic.